**Artifact tool: page or document**

The Artifact tool in Claude Code chooses between two forms, an artifact page and a document. Version 2.1.311 (October 26, 2026) improved that choice. Explainers and visual or interactive work were directed to artifact pages. Documents were kept for writing that people keep editing or pass around.